Two Zoho products can appear in a business pulse report, and they do not share an identifier. In the business-pulse skill of Anthropic's Small Business plugin, support data comes from Zoho Desk, which is its own connector with its own organisation ID and plays no part in Cash & Finance. Ledger data comes from Zoho Books, where each call needs an identifier obtained through `list_organizations` and passed as `organization_id`.